**I assumed anything with video in the Zoom plugin for Claude ends up in one SDK skill, whether I'm embedding a meeting or building my own video experience. Is that how the routing works?**

No, those two cases are routed to different skills. The partner-built Zoom plugin in the anthropics/knowledge-work-plugins repository has a routing reference for `zoom-general`, the skill that triages incoming queries, and it separates them. Embedded meetings are sent to `zoom-meeting-sdk`. Custom video experiences are sent to `zoom-video-sdk`. So a request to embed a Zoom meeting belongs with `zoom-meeting-sdk`, while a request to build a custom video experience belongs with `zoom-video-sdk`. The choice follows the classification step, in which `zoom-general` sorts the query by product intent, platform and integration pattern.